`CREATE ROLE cma_server` begins the PostgreSQL setup for self-hosted Claude Managed Agents on Kubernetes. Connect as an administrator, with `psql` for instance, and substitute the generated `PG_PASSWORD` for `...`:

```sql
CREATE ROLE cma_server LOGIN PASSWORD '...';
GRANT cma_server TO CURRENT_USER;
CREATE DATABASE cma_server OWNER cma_server;
```

The server finds this role and database through the chart value `database.url`, for example `host=10.20.0.5 port=5432 user=cma_server dbname=cma_server sslmode=require require_auth=scram-sha-256`. Omit `require_auth` when the database doesn't store passwords as SCRAM.